**A conversation about prototyping after CMEK is switched on**

Priya and Tomas build prototypes on Claude Platform. Their organization is preparing to adopt customer-managed encryption keys (CMEK), under which a key that the organization manages encrypts covered data.

**Tomas:** I assumed this was invisible to us. Same features, different key.

**Priya:** That's one of three effects. Some data moves under our key, some stays under Anthropic's key, and some features are turned off or work differently.

**Tomas:** I read about coverage on Claude Enterprise last year. Does that carry over?

**Priya:** Don't rely on it. Claude Enterprise has its own coverage description, separate from the one for Claude Platform.

**Tomas:** What will I notice first?

**Priya:** The Playground in the Claude Console. In a workspace that uses our key, **History** and **Share** are off, and the browser no longer saves new prompts and responses.

**Tomas:** My extraction prototype sets `strict: true` on its tools. Is that affected?

**Priya:** It depends on the model. That setting is part of structured outputs, which are turned off in CMEK organizations for Claude Fable and Claude Mythos models. With any other model you keep the feature, and our key encrypts what it stores at rest.

**Tomas:** So if I learn the list of changed features, I know everything that changes?

**Priya:** No, that list isn't exhaustive, and we should review it as a team before setup. Also be careful with beta and research preview features. One that isn't listed as covered might not be covered by CMEK.